**A bare HTTP error with no JSON-RPC body**

An MCP client on Streamable HTTP can receive a `400 Bad Request` for bad headers without any JSON-RPC error attached, and that response can still be compliant. Servers have to include the JSON-RPC error `-32001`, but a proxy or gateway in the path only has to produce a suitable HTTP error status. The lighter obligation is the rule for intermediaries in SEP-2243, the Model Context Protocol header standardization proposal created 2026-02-04. Since that SEP became Final, the current MCP specification has been the place to check for changes.